"Will it lower our bill or not?" asks the product lead of a food delivery company's merchant help assistant. The developer cannot tell, because restaurants ask everything from a single payout date to a quarter's worth of refunds.

The way to find out is to measure. Programmatic tool calling lets Claude call your tools from code in a code execution container, and its actual savings vary with workload shape. Pull a representative sample of real merchant traffic and run it through the Claude API twice. In one run, leave `allowed_callers` off the tools, which keeps them direct-only. In the other, add a code execution tool version to each tool:

```json
"allowed_callers": ["code_execution_20260120"]
```

Compare billed input tokens between the runs before enabling the feature broadly. The second run requires the code execution tool at `code_execution_20260120` or later and a supporting model, for example `claude-haiku-5-5`.